**Q: When is a compaction threshold above 100k worth it?**

It is worth it when the task needs substantial historical context. The Claude Cookbook published November 24, 2025 recommended high thresholds, 100k to 150k tokens, for such work under SDK-based compaction in the Anthropic Python SDK. Compaction replaces the entire conversation history, tool results included, with a summary, so compacting less often keeps more raw detail available to Claude. The tradeoff is a higher cost per call, though with fewer compactions. Set the value through `compaction_control`, used with `tool_runner`:

```python
compaction_control={
    "enabled": True,
    "context_token_threshold": 150000,
}
```

The default is 100k. Opus 4.6 users are advised to use server-side compaction instead.